Wanting to be thorough, an analyst at a cybersecurity news aggregator adds her name and a comments field to the finding she sends back to Anthropic. She also writes the version number in quotes.

Both choices break the rules for a Safety Case response file in Enterprise Frontier Safeguards (beta). This file reports what a team found when Anthropic asked it to investigate messages. Four fields are required:

```json
{
  "schema_version": 1,
  "case_id": "rvc_01Hq3Zt8KpWv5NcR2yLbXs7D",
  "submitted_at": "2026-11-25T16:02:10Z",
  "determination": "no_violation"
}
```

`schema_version` accepts only the number `1`. `submitted_at` is an ISO 8601 time with an offset, such as `Z`. `determination` is `violation` or `no_violation`, and it covers the Safety Case as a whole.

Beyond those, only `policy_categories` and `verdicts` are allowed. Any other field makes the file invalid, so her name and comments belong in her own records.